A warehouse supervisor wants to start by tagging the suspect boxes twenty feet from his desk. He asks why the report puts those last and begins with parts that have already left the building.

That ordering comes from the `ncr-writeup` skill in Anthropic's Claude for Manufacturing plugin, which writes the nonconformance report (NCR) and recommends containment for each place suspect parts may be. The order is always customer side first:

```
installed_at_customer
at_customer
in_transit
wip_at_machine
finished_goods
```

The skill's reasoning is that parts already in a customer's product are the escape, with a contractual clock running, while parts on the plant's own shelf can wait an hour. The supervisor's boxes in finished goods still get an entry and an action, placed after the customer, transit and machine-side locations.